The JSON on the wire does not change, yet code in C#, Go, Java, PHP, or Ruby may name types that disappear when it moves to the Claude API SDK for API version `2026-10-21`. Earlier versions gave every required field with a single allowed value its own enum type, containing one member. The new releases turn these fields into constants and remove the one-value enums. In C# and Go, an optional field of this kind keeps its enum.